**Q: I'm new to this. I want my Claude Code plugin to give Claude access to our database tools. What file do I need?**

You need an MCP server, which is the component that gives Claude tools from an external system. Declare it in a file named `.mcp.json` at the plugin root. The format matches a project's `.mcp.json`. This one declares a server named `db`:

```json
{
  "mcpServers": {
    "db": {
      "command": "node",
      "args": ["${CLAUDE_PLUGIN_ROOT}/server.js"]
    }
  }
}
```

The `mcpServers` wrapper is optional, so the server name can also sit at the top level:

```json
{
  "db": {
    "command": "node",
    "args": ["${CLAUDE_PLUGIN_ROOT}/server.js"]
  }
}
```